Switching a Claude Messages API request from block-level `cache_control` markers to a single top-level one leaves the prices, the minimum token thresholds and the required ordering of context as they were. The search for an earlier cache entry also still covers at most 20 blocks, known as the lookback window. These rules match because automatic caching and explicit cache breakpoints share one underlying prompt caching infrastructure.